A warehouse software company is adding a Claude-based inventory helper. The lead engineer wants a step-by-step record of each staff question, but he's wary of designing a private log format or adopting one that only a single monitoring vendor can read.

The Claude API and the Anthropic SDK trace with OpenTelemetry, a vendor-neutral standard supported by most observability platforms, so the format isn't tied to one supplier. Two terms describe the data. A *trace* is the complete record of a single request as it moves through the system. A *span* is one step within that trace, such as a model request or a tool use. For the inventory helper, a worker's question about pallet counts corresponds to the trace, while the request to Claude and the stock-lookup tool use are spans inside it. He can get these spans by setting up SDK tracing, API tracing, or both.